The `"listing"` scope is one of three scopes for tools in the Managed Agents MCP server (TypeScript) quickstart, alongside `"agent"` and `"session"`. A tool registered with `"listing"` takes no ID. For that reason, the project's CLAUDE.md says such a tool has to filter its own results, and it names `listAgents` as the pattern to follow.